**Lost our copy of a service token, but it's saved in a Claude Tag Bundle. Will `retrieve` show it?**

*I was planning to run this in Python and copy the value out:*

```python
client = anthropic.Anthropic()

bundle = client.beta.organization.claude_tag.bundles.retrieve(
    "capp_011CZkZjLP1cWxj5EtMmdgbq"
)
```

That call reads the Bundle, but it won't give you the token. No endpoint in the Claude Tag API (beta, Claude Enterprise organizations only) returns a credential's secret, so trying a different request won't help either.

A Bundle, the named set of access that Claude uses in Slack channels and workspaces, can hold credentials for outside services, and the API lets you change them. It never lets you read their secrets back, so the value has to come from somewhere other than the Bundle.